Owen, a systems administrator at a Claude Enterprise architecture firm, needs to clear one group's Claude Code configuration once, right now, from his terminal. He doesn't want to write a program for it.

A single curl call to the Delete RBAC Group Claude Code Managed Settings endpoint of the beta Claude Code Managed Settings API does it:

```bash
curl https://api.anthropic.com/v1/organizations/claude_code/managed_settings/rbac_groups/$RBAC_GROUP_ID \
    -X DELETE \
    -H 'anthropic-version: 2026-10-21' \
    -H 'anthropic-beta: ce-claude-code-managed-settings-2026-10-06' \
    -H "Authorization: Bearer $ANTHROPIC_API_KEY"
```

`RBAC_GROUP_ID` holds the RBAC Group's ID, prefixed `rbac_group_`, and `ANTHROPIC_API_KEY` holds an organization-level Admin API key with the `write:claude_code_managed_settings` scope. Owen may omit `anthropic-version`, which is optional, but `anthropic-beta` is mandatory and leaving it out returns `404`. The call also removes the group from `rbac_group_order`.